The founder of a small travel agency wants an AI assistant that books trips, writes itineraries, handles refunds and chases invoices, all from launch day. Her contractor suggests building only the itinerary writer first, and she asks why.

His answer follows a principle in Anthropic's guide "Building effective AI agents": "Start simple, scale intelligently." Anthropic suggests that teams begin with single-purpose agents, each doing one thing well, and then develop them gradually into more sophisticated systems as requirements change. The guide gives three reasons. A simple system costs less to run because it uses fewer tokens and less compute. When something goes wrong, it is easier to debug. It also yields clear metrics that tie to business outcomes. For the agency, that means shipping the itinerary agent, measuring it, and adding more as needs develop.